Placing a Model Context Protocol (MCP) resource inside a message to Claude requires a Claude API content block, and the Anthropic SDK's client-side MCP helpers build one. Go calls the function `mcp.ResourceToBlock(resource)`. Java has `BetaMcp.mcpResourceContents(resource)` and Ruby has `Anthropic::Mcp.resource_to_contents(resource)`. C# provides `BetaMcp.ResourceToContent(resource)`, PHP provides `BetaMcp::resourceToContent($resource)`, and TypeScript provides `mcpResourceToContent(resource)`. For Python, the helper is `mcp_resource_to_content(resource)`.